Claude's GitHub App is how Claude reaches repositories in Claude Tag. The App is installed in a connected GitHub organization, and that installation determines which repositories it reaches. When you add a repository to a Claude Tag Bundle, which grants Claude repository access in Slack, through the Claude Tag API (beta, Claude Enterprise only), the repository must sit in a connected GitHub organization where the App reaches it.